Silencing a rule in Anthropic's hookify plugin does not require deleting it. One boolean in the rule's frontmatter decides whether it fires: set to `false`, the rule is disabled and will not trigger, and set back to `true`, it becomes active again. That switch is the `enabled` field, which the writing-hookify-rules skill lists as required in every hookify rule.

```yaml
enabled: false
```